A developer who wants to swap an outgoing Claude API request for a different one, or to substitute the response that comes back, can do it inside the Anthropic SDK. Simply looking at either one without changing it is also possible. All four abilities belong to SDK middleware, and every middleware on the client has them.